A wedding photographer with two employees is short for payday and has several clients behind on payment. She wants help nudging them, but fears a message going out to a valued client before she has read it.

Step 2 of the plan-payroll skill, in Anthropic's Small Business plugin, handles this by invoking the invoice-chase skill. Claude passes in the gap amount and the date it lands, both taken from the cash forecast. The result is a ranked list of overdue invoices, each with a drafted reminder. Invoices issued through PayPal are queued as PayPal sends, and the rest become mail drafts. The invoice-chase skill owns the ranking, the tone matching and the send path for each invoice type.

Nothing sends without approval. Every reminder stays a draft until she says send, either one reminder at a time or as a batch she names.